Marketing at an antiques-appraisal startup asks for a bar chart that puts the Claude models behind its provenance reports beside rival systems. The developer plans to take Claude's bars from Anthropic's published measurements and the rest from the public leaderboard of DeepResearch Bench II, a benchmark that grades research agents against expert-derived rubrics.

That chart would mislead, because Anthropic's scores are not comparable with the leaderboard. In its November 3, 2026 runs, Claude Opus 4.6 acted as judge under the benchmark's rubric protocol. The original benchmark uses a different judge, and an Anthropic judge may favor the house style.

The figures do support comparisons among the settings Anthropic ran together on the Messages API, such as Claude Opus 5.5 at `medium` effort (59.6%) against Claude Sonnet 5.5 at `high` (57.2%) on 44 tasks. The developer keeps those on one chart and leaves leaderboard numbers off it.